# Steering a live session with the TypeScript Agent SDK

The `query()` function in `@anthropic-ai/claude-agent-sdk` returns a `Query` object. It is an async generator of messages, and it also has methods that control the Claude Code process behind the session. Five of those methods are only available in streaming input mode.

**`interrupt()`** interrupts the query. If the CLI lists `interrupt_receipt_v1` in `SDKSystemMessage.capabilities`, the promise resolves with an `SDKControlInterruptResponse` that lists the messages still pending when the interrupt arrived. A CLI older than v2.1.205 resolves `undefined`.

**`setPermissionMode()`** switches the permission mode, and **`setModel()`** switches the model. Giving `setModel()` either `undefined` or the string `"default"` returns the session to Claude Code's default model. The two settings interact: a session in `auto` mode moves to `default` mode when the new model has no auto mode support.

**`setMcpPermissionModeOverride(serverName, mode)`** applies a stricter permission mode than the session's to the tools of a single MCP server, and `null` removes the override. It needs TypeScript SDK v0.3.187 or later.

**`applyFlagSettings(settings)`** merges values into the session's flag settings layer at runtime. A different method, `updateSettings(source, settings)`, is the one that persists a value: it writes one allowlisted key to the project's local settings file or the user settings file for later sessions, and it needs SDK v0.3.257 or later, which bundles Claude Code v2.1.257.

```typescript
import { query } from "@anthropic-ai/claude-agent-sdk";

async function slowDown(q: ReturnType<typeof query>) {
  await q.setPermissionMode("default");
  await q.applyFlagSettings({ effortLevel: "high" });
}
```

Two more methods govern the session's lifetime. `streamInput(stream)` streams user messages to the session, and the SDK closes the session's input once that stream ends. `close()` is the forceful exit: it ends the query, terminates the underlying process and cleans up all resources.